**Finishing enrollment with two clicks**

The solo developer of a florist marketplace avoids the command line when a web page will do. She applied through the browser, accepted the terms, and now wonders where the final switch lives.

To opt an AWS account in to zero data retention (ZDR) for end customers, she returns to the Amazon Bedrock console, signed in to the same AWS account, and opens **Trusted access programs** at https://us-east-1.console.aws.amazon.com/bedrock-runtime/trusted-access-programs. After Anthropic approves the account, the card displays **Opt in**. She clicks it, then clicks **Opt in** a second time to confirm.

A visible button isn't a reason to press it yet. Requests from shops that aren't eligible, and the marketplace's own usage, must be out of the account first, because ZDR will cover everything the account sends to the models in AWS's program. If the button never shows, the AWS CLI handles the opt-in.